**Polling with `updated_at.gte`**

`updated_at.gte` filters the Compliance API's local session list to sessions whose last inference call is at or after a given time. Claude Enterprise integrations use it to keep transcripts of sessions on users' machines current. Consecutive windows should overlap: set each bound a few minutes before the previous run's start time. This request follows a run that started at 14:00 UTC:

```bash
curl --fail-with-body -sS -G \
  "https://api.anthropic.com/v1/compliance/apps/sessions/local" \
  -H "x-api-key: $ANTHROPIC_COMPLIANCE_ACCESS_KEY" \
  -H "anthropic-version: 2026-10-21" \
  --data-urlencode "updated_at.gte=2026-07-09T13:55:00Z"
```

Deduplicate the returned sessions on `id`, re-fetch their transcripts, and deduplicate messages on `id`.